Writers paste drafts into a feedback tool built on the Claude API, and the text box has no limit. Most submit a short story. Now and then someone drops in an entire trilogy, and that one request costs far more than the developer planned for.

Unbounded user-supplied input calls for token counting as an ingestion gate. The application counts the tokens in a submission at the point where it comes in, before the text is sent on for Claude to process, and compares the count against a limit the developer has chosen. The product decides what happens to oversized input; this tool could ask the writer to submit one chapter at a time. With the gate in place, the size of a user's paste stops setting the cost of a request unchecked.